# Questions and answers about the road trip planner

**What is it?** The road trip planner is a quickstart in Anthropic's anthropics/claude-quickstarts repository. It is a Next.js chat built straight on a Claude Managed Agent session, and the session's event log serves as its state.

**Does it use a chat framework or a database?** It uses neither. Its CLAUDE.md says that a change needing a database does not belong in the quickstart.

**What does it teach?** It covers four API features: streaming session events with `event_deltas`, a vault credential's `injection_location`, per-session `agent_with_overrides`, and `multiagent` coordinator rosters.

**Which files should be read before changing anything?** CLAUDE.md points to `src/lib/use-managed-agent-session.ts` for the client runtime, which has one EventSource, the SDK accumulator and a re-sync on every connect. It points to `agents/setup.sh`, where `injection_location` is set for each credential. It also points to `agents/roadtrip-planner.md`, home of the planner prompt and the `multiagent` roster, which refers to the reviewer by the path `agents/plan-reviewer.md`.

**Can the reviewer agent be given tools?** CLAUDE.md lists a tool-free reviewer as an invariant. The toolset is deny-by-default, set with `default_config: {enabled: false}`, and the reviewer's prompt agrees. The critique has to rest on the planner's draft alone, a poisoned draft should find no tool to reach, and a second agent's curl calls should not fill the interface's rail.

**Who starts the review?** The planner does, guided by the "Review step" part of its prompt. No request comes from the user or the app.